**Our spend is split over a bunch of Workspaces in the Claude Console. I figured the only way for our accountant to see all of it is to make him an Admin. True?**

That isn't necessary. Anyone who holds the organization-level Billing role in the Claude Console can view cost, usage, and limit values across all Workspaces, so your accountant gets the full picture with Billing alone.

The Billing role also lets him manage billing details, use the playground, and view MCP tunnels, though it cannot access the Claude Code workspace in your organization. Admin would hand him much more, including management of users and their role assignments and automatic Workspace Admin permissions in every Workspace.